**Keeping a month of sensor readings out of the prompt**

Each greenhouse in a commercial nursery logs temperature every minute. When a grower asks which houses overheated last month, the developer's assistant pulls in enormous reading dumps and crowds out the conversation. The developer has been trimming the data by hand before sending it.

Programmatic tool calling on the Claude API handles this inside a code execution container. With a supported model such as Claude Fable 5.1 and tool version `code_execution_20260120` or later, Claude writes Python that calls the readings tool, then filters and aggregates the large outputs in code, or writes them to files. Only the final output of that code, for instance a short list of houses and peak temperatures, enters the context window. The raw tool results from those programmatic calls are not added to Claude's context and do not count toward input or output token usage.